**Tracking down the unpriced model behind a 400**

A create call that carries a spend cap comes back with status 400 and says that no list price is available for the model. In Claude Managed Agents (beta), this means some model the session would use has no public list price, so its consumption could not be counted. Look first at the session's own agent. Then go through each agent under `predefined_agents` in `subagents` and in `workflows`, and finally the advisor. Any one of them is enough to block a session budget at creation.